**Q: I've gotten used to adjusting effort in Cowork, and I'm starting to use Claude Code. Was that a claude.ai-only thing?**

It isn't limited to claude.ai. The effort setting you know from Claude Chat and Cowork also exists in Claude Code, where the associated command is:

```
/effort
```

It is the same setting, so the idea carries over. Effort controls how thoroughly Claude works through a task on its own before returning an answer. Raising it means longer thinking, more tool calls and more checking, and lowering it gives a quicker, more direct pass.